# Troubleshooting: a Claude project seems to be missing

**Symptom:** You expect to see a classic project on the Projects page (claude.ai/projects), but it isn't where you looked.

**Check 1: the other tabs.** The page divides projects among three tabs. "Your projects" holds only what you created. "Organization" holds projects that other members have shared with your organization. The third tab is "Shared with you." Look through all three before concluding that the project is gone.

**Check 2: the archive.** Archiving tidies the project list and is meant for finished or inactive projects that may be needed for reference. An archived project drops to the bottom of the main projects list and can be opened from the archived projects tab on the Projects page. Its conversations are still accessible.

**Fix, if it was archived.** You have two routes back to an active project:

- In the archived projects tab, locate the project, click its "..." button and select "Unarchive."
- Open the archived project, click the "..." button in the upper right corner and confirm that you want to unarchive it.

**Related symptom: no way to delete it.** Archived projects cannot be deleted. Unarchive first, and the delete option appears. Deleting is permanent, and the project's chats, files and instructions can't be restored.

**Prevention.** Pin a project that you open often, and it will show among your pinned items in the left side panel. Choose "Pin" from the project's "..." menu on the Projects page, or click the pin icon in the upper right corner of the open project.